**Can I type `owner/repo` to point Claude Tag at a GitLab project?**

*That shortcut works for our GitHub repos, so I assumed GitLab behaves the same.*

The shortcut belongs to GitHub. In a Claude Tag thread, typing `owner/repo` in your message auto-attaches a GitHub repository. For a GitLab project, give Claude the full project URL instead, and Claude reads the project through the GitLab API using the connector's token.

Reading through the API is different from having a clone. The GitLab connector can't clone a private project over HTTPS, because its token does not authenticate git. If you're in a thread that existed before the connector was added, also ask Claude to use GitLab by name.